"Match the tool to the task" is a key takeaway in Claude Academy's AI Fluency for Small Businesses course. It means that data with higher sensitivity needs stricter privacy settings in the AI tool that receives it. The advice connects to Delegation, the upfront decision about the right task, the right tool and the right data to bring to AI.